**I've been using Claude Code on the web for a while and my team just started tagging @Claude in Slack. Will it see my local edits, and does it respect the CLAUDE.md we committed?**

Think of a Claude Tag session as behaving like a Claude Code web session. It works from a fresh clone of your repository, not from the files on your machine, so edits that exist only in your local working copy aren't visible to it. The configuration you checked in does carry over: the `CLAUDE.md` files and skills committed to that repository apply in the Claude Tag session just as they do in a web session. They load once Claude has cloned the repository, which requires your Slack message to name a repository that an admin granted to the channel.